**My mental model is a ladder: Claude Fable 5.1 on top with strict thinking rules, Claude Opus 5.5 a rung below with looser ones. Is that right?**

For preserved thinking, picture them side by side. The prefix check verifies that the conversation before a replayed thinking block is unchanged, and every rule about Claude Fable 5.1 running that check also holds for Claude Opus 5.5. As observed on 2026-09-23, Claude Opus 5.5 answered an edited history with a 400 when `prefix_mismatch_behavior` was `"error"`.

The two models differ in which models read whose thinking blocks. For instance, Claude Fable 5.1 reads blocks from Claude Opus 5.5, while Claude Opus 5.5 reads none from Claude Fable or Claude Mythos models. Apply the same history discipline to both on the Claude API, and check model switches separately.